Elena is planning a Zoom app for a meeting-room television. A colleague insists that she must first set up a web address for Zoom to send people back to after they approve the app, and she doubts that a TV needs one.

That address is called a redirect URI. The OAuth flows guide in the Zoom plugin for Claude, from Anthropic's knowledge-work-plugins repository, says only one of Zoom's four flows requires it: User OAuth, where the user authorizes in a browser. Server-to-Server (S2S) OAuth, Device Flow and the Chatbot flow do not need one.

Elena's television fits Device Flow. The TV shows a short code, the user enters it on a separate device, and the TV polls `https://zoom.us/oauth/token` until the user has authorized. The guide warns that "Use App on Device" must be enabled in the app settings.